Before a planned upgrade, an engineer at a logistics-dashboard vendor lists the cluster's disks and finds two surprises: some belong to agent sessions deleted months ago, and a teammate still pulls reports from them.

Two separate behaviors of self-hosted Claude Managed Agents on Kubernetes can leave such disks, and they carry different risks.

The first is the storage class. If its reclaim policy is `Retain`, the disk behind a session's `/workspace` volume and the files on it outlast any deletion, including an uninstall.

The second is the release. Some earlier releases keep the volumes of deleted sessions, and upgrading from one of those releases deletes the volumes permanently. The engineer should check the storage class's reclaim policy and the installed release, and have the teammate's reports, along with any other needed files, copied out before the upgrade begins.